**Q: We run two Node apps that use Sign in with Claude, one on `openid-client` v5 and one on NextAuth.js v4. Both expect RS256, but the ID tokens arrive as ES256. Is the fix different for each?**

The setting has the same name and value in both libraries, and only its location differs. You set `id_token_signed_response_alg` to `ES256`:

```js
id_token_signed_response_alg: "ES256"
```

- With `openid-client` v5, put it in the client's metadata.
- With NextAuth.js v4, put it in the provider's `client` option.

Anthropic signs ID tokens for Sign in with Claude (in beta) with ES256 until an app is switched to RS256 in the Claude Console. This setting tells each library to accept those ES256 tokens, and it does not change how Anthropic signs them.